**Questions and answers about Docling MCP in the Claude marketplace**

*Who makes Docling MCP?*
The Docling team makes it. The plugin's entry in the Claude marketplace carries the line "Made by Docling team".

*What kind of plugin is it, and what is it for?*
According to its marketplace description, Docling MCP is an MCP server whose job is processing and analyzing documents.

*Does it rely on a remote service, or can it convert documents locally?*
It supports both. The description lists "remote API and local conversion support", which means that a remote API and local conversion are each available.

*Which developer tier does the plugin have?*
Docling MCP is in the Verified tier. A developer tier is a label shown on the plugin's marketplace entry, and Verified marks plugins that come from developers whose identity Anthropic has verified.

*Whose identity did Anthropic verify?*
The verification applies to the developer. Because the Docling team is the listed maker of Docling MCP, the Verified tier tells a reader that Anthropic checked and confirmed that developer's identity.

*Where is the plugin listed?*
Its entry is at https://claude.com/marketplace/plugins/docling-mcp, where it appears under the name Docling MCP with an "Add to Claude" link.